**What does the PDF Tools plugin in the Claude marketplace actually do?**

PDF Tools turns Claude Desktop into a PDF workstation built on local file operations. You open a PDF that is already on your computer and work with it from there. The plugin has an interactive viewer for reading and searching, and it can fill and sign forms, extract text and data, and merge, split and compare documents. Its marketplace listing also says Claude can inspect PDFs visually, manage pages and return document content for analysis to the selected MCP host, meaning the application that runs the plugin.